Grace answers internal help desk tickets for several client companies. Three developers write in on the same morning, each unable to get Claude Code to script its tool calls and each quoting a different message.

All three concern Code Mode, the experimental feature in which Claude writes JavaScript that makes several tool calls in one step. Each message is a reason shown after `Code Mode (experimental) isn't available`.

- `couldn't save your answer`: the developer makes `~/.claude.json` writable.
- `your organization's settings don't allow it`: the developer asks their administrator about the managed setting.
- `it isn't offered yet to organizations under HIPAA`: the developer turns off Code Mode to stop seeing the line.

Grace reminds them that `/status` shows the reason too, and that they should start a new session after making the change.